`type` and `name` are the only fields in a declaration of the Claude API's built-in bash tool:

```json
{"type": "bash_20250124", "name": "bash"}
```

An `input_schema` must not be passed, because the schema for this Anthropic-defined tool is built into the model and cannot be modified. The name alone does not select the tool. Defining a custom tool that happens to be called `"bash"` produces an ordinary user-defined tool, which lacks the built-in behavior.